**A managed setting that waits on Claude Desktop**

Administrators whose Claude Desktop sessions use third-party providers received a new entry for managed settings in the November 12, 2026 Claude Code release. Adding it has no effect until the Claude Desktop app itself includes Claude Code 2.1.323, the version that introduced the support. The entry in question is `CLAUDE_CODE_AUTO_MODE_MODEL`.